A vice president of engineering at an online retailer has to choose between two plans by Friday. On his desk are design documents, staffing notes and a revenue forecast, and nobody has seriously argued against the option he favors.

Two topics of the claude.com webinar "AI as an Engineering Leadership Multiplier", dated Oct 8, 2026, address this position. The first is using AI to rapidly synthesize complex technical, organizational, and business context into the key decisions, risks, and open questions that require attention. The second is improving decision quality by using AI as a thought partner, which the webinar's listing spells out as pressure-testing decisions, challenging assumptions, and surfacing alternatives. Sudheer Anne, Head of Engineering, Capital at Stripe, is the featured speaker.